**Writing text over outgoing Zoom video**

To stamp a word such as "Live" on each frame in the Zoom Video SDK for Web, the code first copies the original frame with `ctx.drawImage(input, 0, 0)`, then writes on top with `ctx.fillText`, and finally returns `true`. The context comes from `output.getContext('2d')`. All of this sits in `processFrame(input, output)` of a class extending `VideoProcessor`, whose constructor calls `super(port, options)`. The partner-built Zoom plugin in anthropics/knowledge-work-plugins gives this as its basic example.

```javascript
class MyVideoProcessor extends VideoProcessor {
  constructor(port, options) {
    super(port, options);
  }

  processFrame(input, output) {
    const ctx = output.getContext('2d');
    ctx.drawImage(input, 0, 0);
    ctx.fillText('Live', 20, 40);
    return true;
  }
}
```